**I've set up both a skill and a connector. When I send Claude one request, what does each do, and where does a plugin come in?**

Your request, whether typed in chat, Cowork, or Claude Code, goes to Claude. If the request needs it, Claude reads the skill, which holds your written steps, format, or checklist. Claude also calls the connector, a connection to the service's MCP server, and the connector reads and acts in the service you use, such as files, a calendar, chat, an issue tracker, or an internal API. The plugin is optional. It is a wrapper that packages the skill and the connector together, so both arrive in one install.